**Q: While my dev build runs, Claude Code keeps failing on the same file with "symlink resolution changed after permission was checked". What's going on, and how do I stop it?**

A link on that path is changing between Claude Code's permission check and the actual operation. `its symlink resolution changed after permission was checked` means a symlink along the path, or at the root of a Grep or Glob search, got replaced in that window. The variant `its parent-directory symlink resolution changed after permission was checked` applies to writes: a directory the write path goes through no longer resolves to the approved location. Since yours repeats on one path, track down whatever keeps rewriting the link; build tools and file watchers are typical examples. Alternatively, ask Claude to use the file's resolved path in place of the linked one.